**We're a Google Cloud shop. Can Claude Code still run on Vertex AI, and can we sign in with an API key?**

It can, under a new name: Vertex AI is now Google Cloud's Agent Platform, the Claude Code deployment option best suited to GCP-native deployments. The authentication method for this option is GCP credentials. An API key is among the methods for Amazon Bedrock, Claude Platform on AWS, Microsoft Foundry and the Anthropic Console, but not for this one.

Google Cloud's Agent Platform bills pay-as-you-go through GCP, with cost tracking in GCP Billing. It is offered in multiple GCP regions, and its enterprise features are IAM roles and Cloud Audit Logs.